To get a Figma design implemented in code, a Claude Code user can paste the design's URL into a request and ask Claude to implement it. A prompt such as "Implement this Figma design: [paste Figma URL]" does this, with the real link taking the place of the brackets. Sharing a URL this way is the basic method of using the Figma plugin from the Claude plugin marketplace.